# Meetings, Webinars and Video SDK Sessions Compared in `@zoom/rtms`

Zoom RTMS media, such as audio, video and transcripts, can come from meetings, webinars or the Video SDK. According to the SDK Quickstart in the RTMS skill of the partner-built Zoom plugin for Claude, the `@zoom/rtms` SDK treats these products almost the same way.

| Product | Identifier | Start event | Stop event |
|---|---|---|---|
| Meetings | `meeting_uuid` | `meeting.rtms_started` | `meeting.rtms_stopped` |
| Webinars | `meeting_uuid` | `webinar.rtms_started` | `webinar.rtms_stopped` |
| Video SDK | `session_id` | `session.rtms_started` | `session.rtms_stopped` |

**What differs.** An app has to handle only the different webhook event names. Two constants cover every RTMS product:

```javascript
const RTMS_EVENTS = ["meeting.rtms_started", "webinar.rtms_started", "session.rtms_started"];
const RTMS_STOP_EVENTS = ["meeting.rtms_stopped", "webinar.rtms_stopped", "session.rtms_stopped"];
```

**What is shared.** The rest of the protocol is identical, and `client.join(payload)` accepts either `meeting_uuid` or `session_id` transparently. One handler therefore serves all three products. After `import rtms from "@zoom/rtms"`, the app calls `rtms.onWebhookEvent(({ event, payload }) => {...})`, which runs on a webhook server that the SDK starts by itself. In the minimal form, the handler returns early for anything other than a start event; otherwise it builds a `new rtms.Client()`, registers callbacks such as `onTranscriptData` and joins, leaving the WebSocket work to the SDK.

Bookkeeping is shared too. The quickstart's complete example stores clients in a `Map` whose key is `payload.rtms_stream_id`. A start event for a stream that is already in the map is skipped so that no duplicate connection is made. Any of the three stop events leads to `client.leave()` and removal of the entry, and the `onLeave` callback also removes it.